An engineer lets Claude request close-ups of large architecture diagrams by naming pixel positions. The crops his code returns keep landing beside the thing Claude wanted to see.

Resizing is the thing to check. Images over a model's size limits are automatically scaled down before Claude sees them, and the coordinates Claude uses are pixel positions in the image it saw. On high-resolution-tier models such as claude-fable-5 and claude-sonnet-5, the limits are 2576 pixels per side and 4784 visual tokens.

The Claude Cookbook zoom tool, a Python tool that crops a requested region and returns it magnified, handles this up front. It pre-resizes each image with `resized_size()`, the reference implementation from Anthropic's public docs. The pixel coordinates Claude emits in `zoom(x1, y1, x2, y2)` then map 1:1 onto the image the engineer holds.